**Link-status duties of a Linked billing app**

A Linked billing app (Claude Platform, beta) is responsible for tracking and communicating link status. When a customer unlinks, the developer receives no webhook event and no email, so the app must check periodically whether customers remain linked. Toward the customer, Anthropic doesn't guarantee that an email is sent or delivered. The app should tell customers itself whenever it unlinks them and shouldn't depend on email to let them know that they're linked.